**Bad versus good: three entries from the review-reputation gotchas file**

The file `small-business/skills/review-reputation/reference/gotchas.md`, in the GitHub repository anthropics/knowledge-work-plugins, supports the review-reputation skill of Anthropic's Small Business plugin. It is a list of common mistakes in which each entry explains "Why it matters" and pairs a bad approach with a good one. The three entries compared here each concern a number or list that misleads the business owner.

| Topic | Bad approach | Good approach |
|---|---|---|
| Ratings across platforms | "Your overall rating is 4.2 across 45 reviews." | Report Google and Yelp separately, each with its review count, and do not average them. |
| Customers who have gone quiet | Sort every customer by days since last order and hand over 200 names. | Measure each customer against their own median interval, then rank by past value. |
| HubSpot returns 0 tickets | Show a warning to check the connection or permissions. | Record `HubSpot tickets: 0` in the Sources section and continue. |

The reasons differ from row to row. A blended rating merges different populations of reviewers into a figure that exists on no platform, and the owner is likely to repeat it to customers. A list ordered by longest gap is crowded with contented annual customers and one-time buyers, which is why the file prefers fifteen names the owner will call to two hundred they won't. A count of zero tickets is legitimate for test portals and new accounts, so a warning there only adds noise and erodes trust. The file reserves a HubSpot connector flag for cases where authentication itself fails.